# Building a transcript viewer for Claude API tool search turns

A debugging UI that displays agent conversations needs a label for each block that tool search produces. Tool search is the server-side tool that lets Claude 4.5 and later models find deferred tools on demand. Take the request "What is the weather in San Francisco?" with the regex variant. The assistant content holds five blocks, and the response ends with `stop_reason: "tool_use"`.

| Order | Block type | What the viewer shows |
|---|---|---|
| 1 | `text` | Claude announces that it will search |
| 2 | `server_tool_use` | Search for `weather`, ID `srvtoolu_01ABC123` |
| 3 | `tool_search_tool_result` | Found `get_weather` |
| 4 | `text` | Claude reports finding a weather tool |
| 5 | `tool_use` | `get_weather` with `{"location": "San Francisco", "unit": "fahrenheit"}` |

**Pairing rows 2 and 3.** The result's `tool_use_id` holds the `srvtoolu_...` ID of the search. Its `content` is an object of type `tool_search_tool_search_result`, and the names sit in `tool_references`. This Python function reads them from the JSON form of the block:

```python
def found_tools(block: dict) -> list:
    return [ref["tool_name"] for ref in block["content"]["tool_references"]]
```

Render from a copy, because the original block stays in the message history unmodified.

**Showing the cap.** The search input here is `{"pattern": "weather", "limit": 10}`, so at most 10 tools could come back. Display 5 when `limit` is absent, as that is the default; valid values are integers from 1 to 10,000.

**The "awaiting result" badge.** Attach it to row 5 only. The `tool_use` call (`toolu_01XYZ789`) waits for your application to run the tool and send a `tool_result`. Row 2 already ran on Anthropic's servers and must never be answered with one.